`init(item)`, `login()`, `logoff()` and `fetchUI()` are the service lifecycle methods of the Zoom Contact Center Android SDK, as the Android Reference Map lists them. That map is part of the Zoom plugin, a partner-built Claude plugin in the GitHub repository anthropics/knowledge-work-plugins. The lifecycle method `init(item)` is a separate entry from `ZoomCCInterface.init(...)`, which the map files under SDK initialization and context.